**`onUserRecordingConsent` in the Zoom Video SDK for Windows**

`onUserRecordingConsent(IZoomVideoSDKUser* user)` is a delegate callback in the Zoom Video SDK for Windows. It reports a user who gave consent to be recorded, passing that person as an `IZoomVideoSDKUser` pointer. The cloud recording example in the Zoom plugin (anthropics/knowledge-work-plugins) overrides it to log the name, which it reads with `user->getUserName()` and writes through `std::wcout`.

```cpp
void onUserRecordingConsent(IZoomVideoSDKUser* user) override {
    std::wcout << L"User gave recording consent: " 
               << user->getUserName() << std::endl;
}
```